Every change on Lucía's Azure DevOps project merges into `develop`. She asked for a pull request against that branch, saw that her work was still uncommitted, and is about to try again without reading the notice on screen.

That notice is worth reading. On GitLab, Bitbucket, or Azure DevOps, Claude Code's `/ship` command, which opens a pull request or merge request, explains why it held back. If a message starts `/ship didn't commit or push by itself` or `Nothing pushed:`, the words after that opening give the cause. In VS Code and the Desktop app, the message starts `/ship didn't commit or push anything`.

When Lucía next types `/ship`, or `/steward`, which starts Claude's ongoing work on a pull request that is already open, she includes the base branch that she named the first time:

```
/ship origin/develop
```